The Lumnia plugin for Claude, which handles legal requests to law firms, offers two routes for sending invitations to those firms. One route goes through Lumnia itself. The other uses a mail tool that the user has connected, such as Outlook, and it requires the user's approval. The engagement is confirmed in Lumnia.